To get a one-page HTML plan for a task, a user types a slash command and then states the task in plain words. Someone who wants a send-later feature added to a composer would write the following line, which is the example in the plugin's own README:

```
/html-plan add send later to the composer
```

The command at the start, `/html-plan`, belongs to the html-plan plugin from the anthropics/claude-plugins-community repository, and everything after it describes the work.